**Q: End date on a Security posture attestation: is that also its deletion date?**

No. When an attestation on the Security posture page in claude.ai reaches its end date, or ends automatically, Anthropic keeps both of its stored parts. Those are the fields, such as the control, the value, and who attested, and the comment, which is the written answer saved with the attestation. Your organization's custom conversation retention period does not act as a deletion date either: when that period passes, the fields and the comment are both kept. Under the general storage rule, Anthropic holds them until someone clears the attestation or Anthropic deletes them along with your organization.